`ToolBash20250124Param` and `ToolTextEditor20250728Param` declare the bash and text editor tools in the Anthropic Go SDK. Anthropic defines both tools, but they are client-executed: when Claude emits a `tool_use` block for either one, your application handles it locally. They are wrapped in `ToolUnionParam` through `OfBashTool20250124` and `OfTextEditor20250728`. The editor's field name has no `Tool` in it, unlike the struct it points to.

```go
tools := []anthropic.ToolUnionParam{
    {OfBashTool20250124: &anthropic.ToolBash20250124Param{}},
    {OfTextEditor20250728: &anthropic.ToolTextEditor20250728Param{}},
}
```